After `param.SetJSON` (Anthropic Go SDK v1.20.0 or later) runs on a `MessageNewParams` value, the attached raw JSON becomes the request body. The SDK sends it in place of the struct's body fields, so assigning a new value to one of those fields does nothing to what the Claude API receives.

```go
param.SetJSON(b, &params)
params.MaxTokens = 2048 // not sent; the JSON in b is sent
```